**Q: If my agent uses web search or web fetch on self-hosted Claude Managed Agents, does my server go out and hit those websites? Do I need to open egress for it?**

Your server makes no connections of its own for either tool. Web search and web fetch are run by the inference provider, the service that answers the server's model calls, wherever that provider offers them. The tools therefore add no websites to the server's outbound destinations, and availability depends on the provider you use. Both also start disabled. If an agent can't search or fetch, check whether you've turned on the web tools in the server's settings, because neither works until you do.